Finding the code of an Anthropic SDK for the Claude API starts from the language. Anthropic publishes SDKs for Python, TypeScript, Java, Go, Ruby, C#, PHP and Rust, each in a GitHub repository under `github.com/anthropics/`. For Go the address is `https://github.com/anthropics/anthropic-sdk-go`. The others are named `anthropic-sdk-rust`, `anthropic-sdk-php`, `anthropic-sdk-csharp`, `anthropic-sdk-ruby`, `anthropic-sdk-java`, `anthropic-sdk-typescript` and `anthropic-sdk-python`.